The founder of a small medical device company wants her study protocol to point to the FDA records on comparable products. She is using the clinical-trial-protocol skill in Anthropic's anthropics/healthcare GitHub repository, which supports devices through the Investigational Device Exemption (IDE) pathway.

When the intervention is a device, Step 4 tells Claude to add 5-10 device-specific references to Section 11. The templates cover four kinds of FDA document:

- the predicate device's 510(k) Summary, cited with its K number
- the De Novo Classification Order, cited with its DEN number
- the device classification, cited with its product code
- Class II Special Controls Guidance for the device type

The first template reads:

```
FDA. [Predicate Device] 510(k) Summary. K[number]. [Date]. Available at: https://www.accessdata.fda.gov/...
```

This category applies only to devices. The resulting protocol is preliminary and is not an FDA determination or approval.